The deck-refresh skill in Anthropic's pitch-agent plugin describes a number update as "a destructive operation on a deck someone spent time on." For that reason, its Phase 3 tells Claude to show the full change list, formatted to be scannable, before editing a single thing. Claude then requests approval through `ask_user_question`, offering three options: proceed as shown, proceed but skip the flagged items (possibly derived figures outside the user's mapping), or revise the mapping first.